**Picking up yesterday's conversation**

Samir, a research software engineer, ends each day by pasting his exchange with Claude Code into a notes file, afraid that closing the terminal will erase it. Each morning he pastes it back in.

He can drop the habit. Claude Code keeps a transcript, the stored record of a session. The conversation is what he and Claude exchange, and the transcript is that conversation kept as a file, by default here:

```text
~/.claude/projects/<project>/<session-id>.jsonl
```

Claude Code reads this file back when you resume, which is how a conversation continues after the session ends. Samir can resume with `claude -c`, and a session he left by running `/clear` stays available through `/resume`. When he only wants to look through the same conversation on screen, the transcript viewer provides that view.